**Decision guide: does the NetSuite SuiteCloud plugin match your work?**

Three questions help a developer or team judge whether the NetSuite SuiteCloud plugin is relevant to them. The answers draw on how the plugin is described in its Claude marketplace listing.

**Are you in the intended audience?** The plugin is meant for SuiteCloud developers and for SuiteApp teams. Its stated purpose is developing NetSuite SuiteCloud solutions using SuiteScript, SDF and best practices, so people who build such solutions are the ones it addresses.

**Does your task fall in an area that its skills support?** The plugin comes with skills that support key areas of SuiteCloud development. A developer working with SuiteScript, SDF or UIF SPAs will find all three among the areas that the listing names. Security and permissions are named too, as are documentation and modernization. For a team that follows SAFE Guide best practices, those practices are also on the list. Because the listing offers these areas as examples, a task outside them is neither confirmed nor ruled out by the description.

**Is the promised result the one you want?** By the listing's account, the plugin helps its users produce code and project artifacts with three qualities: accuracy, security and maintainability. This is the listing's claim about what the plugin helps developers and teams create.

**Where to find it.** The plugin's page on the Claude marketplace is claude.com/marketplace/plugins/netsuite-suitecloud. On the question of what it works with, the listing states: "This plug-in is compatible with Claude."